**Our pull requests sit around until people give up on them. How is Qodo supposed to help with that?**

Anthropic's customer story says that teams using Qodo, which is built on Claude, get shorter review cycles because Qodo's recommendations are actionable and can be applied directly. The story credits this with preventing the stale and abandoned pull requests (PRs) common in traditional workflows. Two other functions support review. Qodo generates clear PR descriptions that help developers understand AI-generated code, and it checks that code complies with the requirements of the ticket.